After approval for Anthropic's Cyber Verification Program, an organization that uses Claude in the cloud has access levels to enable separately for every AWS account or Google Cloud project it has linked. Billing details may be requested before this step, and the account may not reflect the change right away. The control is in the Verification Portal, on the program's page, under **Access on linked accounts**.